**Worked example: a first digest for a new user**

A user with no earlier watchlist asks Claude for a deal flow digest, and the funding-digest skill from the S&P Global plugin applies. A returning user's sectors or companies would be taken from conversation history. For this new user, the skill has Claude ask for at least one sector, any specific companies (optional) and a time period.

The user names AI, Fintech and Biotech, adds two companies by brand name, and gives no period. The default of the last 7 days applies, and Claude calculates the exact `start_date` and `end_date` from it.

The two named companies join the universe, the list of companies to be queried, directly. They still go through pre-validation triage, the `get_info_from_identifiers` check of whether a name resolves and what its status is, since even well-known brand names can fail silently.

Each sector aims for 15–40 resolved, operating companies, so a multi-sector digest might reach 50–100+. Suppose this one comes to 60. A universe of 50 or more companies is processed in groups of 15–20, here four batches of 15. After every batch, Claude looks for companies with empty results and runs the fallback steps, such as trying the legal entity name or `company_id`, before starting the next batch.

The `transaction_id` values from successful results are then enriched together:

```
get_rounds_of_funding_info_from_transaction_ids(
    transaction_ids=[all_funding_ids]
)
```

One call, or a small number of calls, is used instead of one per transaction, because the tool handles batches efficiently.